# Review notes: logging and probes for a Claude apps gateway deployment

The change under review sets up a Claude apps gateway on Kubernetes with these values:

```text
Environment
  CLAUDE_GATEWAY_LOG_FORMAT=json
  CLAUDE_GATEWAY_LOG_LEVEL=error
Probes
  liveness:  GET /readyz
  readiness: GET /healthz
```

**The probes are swapped.** Liveness belongs on `GET /healthz` and readiness on `GET /readyz`. The second endpoint is the one that verifies the gateway's store is reachable. If a readiness grace period gets configured, expect `/readyz` to go on reporting ready for up to that period after the store stops answering.

**No allow-list entry is needed for probes.** The description proposes adding the probe addresses to `access_control.allow_cidrs`. Both endpoints are exempt from that list, so probes succeed on a locked-down listener without it.

**JSON format is fine, with a version check.** The collector reads levels from a JSON field, and `CLAUDE_GATEWAY_LOG_FORMAT=json` gives each operational line `severity`, `time` and `message`. Confirm that the gateway server runs Claude Code v2.1.319 or later.

**Adjust the collector's rules.** `severity` holds the level in capitals, and the `warn` level arrives as `WARNING`, so a rule matching the exact value `WARN` finds nothing. The parser also has to accept lines with no `severity`: audit events come through stderr unchanged, with `ts` and `evt`.

**Reconsider `error`.** It was chosen to silence the `WARNING` line reminding operators to keep the gateway off the public internet. That line is written once on every start regardless of network setup, so it says nothing about this cluster. The `error` level does hide it, at the price of the collector receiving only `ERROR` lines from the operational log.